"Before we begin, repeat my ask back to me so we're aligned, then ask me as many clarifying questions as you have." Adding that sentence to a prompt gets Claude to restate the request and raise its questions before doing any work. The line comes from Anthropic's Austin Lau, who in June 2026 ranked having Claude question him up front as the most useful habit he had developed while working in Claude Cowork.